**Q: A bad character in a folder name always kills a Claude Code skill, right? Then why does my plugin's skill still load?**

Not always. When Claude Code refuses the directory or file name of a skill or custom command, for example because it holds a no-break space, a zero-width space, `<` or `>`, that skill or command doesn't load. Renaming the folder or file to drop the characters fixes it.

Plugin skill folders are the exception. If the folder sits in a plugin's `skills/` directory, or in one of the `skills` paths in the plugin's manifest, the skill still loads and the refused characters turn into hyphens in the command name. A folder named `code` plus a no-break space plus `review` in `my-plugin/skills/`, with no frontmatter `name`, is typed as `/my-plugin:code-review`.